The `proposed-detectors.md` file from the fraud-detection skill in Anthropic's anthropics/healthcare repository records three things about each adjudicate-time check, a markdown check for patterns that need judgment. It states the pattern, names the existing detector that the check sharpens (D2, D4, D7 or D13), and supplies the check text to be written to this path:

```
checks/<slug>.md
```